**Thread results go to the workflow, not the client**

A thread's result, in Claude Managed Agents dynamic workflows (beta), is what an agent in a run returns to the workflow, the program that collects and combines such results. The client doesn't see it. Also out of view are the tool calls with which the agent starts and manages runs, along with the workflow's code. For the code there is a workaround, since the client can ask the agent for the workflow.